**How do I give a prompt to a Claude Managed Agents session in C#?**

*Session is created. What call takes the user's text?*

You send it as an event. The beta method `client.Beta.Sessions.Events.Send` takes the session ID and a list of events, each one a `BetaManagedAgentsEventParams` from the namespace `Anthropic.Models.Beta.Sessions.Events`. User text goes in a `BetaManagedAgentsUserMessageEventParams`, whose `Content` holds text blocks.

```csharp
using Anthropic.Models.Beta.Sessions.Events;

Task Send(BetaManagedAgentsEventParams e) =>
    client.Beta.Sessions.Events.Send(session.ID, new() { Events = [e] });

await Send(new BetaManagedAgentsUserMessageEventParams
{
    Content = [new BetaManagedAgentsTextBlock { Text = "Write a script that prints the first 20 primes" }],
});
```

A small `Send` helper like this is worth keeping, because tool confirmations and custom tool results travel through the same call. Open the session's event stream through `WithRawResponse` before sending, since a stream carries only later events.